Priya, a financial analyst who writes Python scripts, keeps pasting her Anthropic key into every file that talks to Claude. Each time the key changes she edits several files by hand, and she wants one place to set it.

The `anthropic` Python library can take the key from an environment variable. The Claude Cookbook guide "Retrieval augmented generation", published July 2, 2024, creates its Claude client this way:

```python
import os
import anthropic

client = anthropic.Anthropic(
    api_key=os.getenv("ANTHROPIC_API_KEY"),
)
```

Reading the key from `ANTHROPIC_API_KEY` is the client's default behavior, so passing `api_key` explicitly is optional. Once that variable holds her key, Priya can shorten the call:

```python
client = anthropic.Anthropic()
```

Both forms use the value of `ANTHROPIC_API_KEY`. Her scripts no longer need the key written into them, as long as the variable is set in the environment where they run.